To find out which options of a Claude Code plugin still have no value, or to store new option values supplied on stdin, there is a command-line route that was released on September 29, 2026 in Claude Code 2.1.285. Saving values takes the `--values-stdin` flag; leaving the flag off only displays the options. The command is `claude plugin configure`, followed by the plugin's name:

```
claude plugin configure <plugin> --values-stdin
```